Kwame is cautious with admin scripts and likes to preview a change before making it. He is about to load a local manifest of the Claude Office add-in on his laptop, finds no preview mode, and wonders how he will undo the change.

In Anthropic's claude-for-msft-365-install plugin, the sideload scripts install directly with no dry-run, because sideloading is additive and idempotent. The destructive `clear-addin-cache` scripts are different: they dry-run by default and remove nothing until told to apply.

The install names its entry by the add-in's `<Id>`, so removal is the exact inverse, written generically as `clear-addin-cache.{sh,ps1} --id <GUID> --apply`. On each platform it looks like this:

```bash
./scripts/clear-addin-cache.sh --id <GUID> --apply
```

```powershell
.\scripts\clear-addin-cache.ps1 -Id <GUID> -Apply
```

Kwame doesn't need to memorize these, since the sideload script prints the precise remove command when it finishes.